**ticket-deflector when voice-profile.md is empty**

The ticket-deflector skill in Anthropic's small-business plugin normally drafts customer replies from the owner's voice profile in `../../../shared/voice-profile.md`. If that file holds no profile yet, the skill tells Claude to follow the file's "When there is no sample" instruction and ask for three emails the owner was happy with. The owner may decline or have nothing handy. In that case Claude is to write plainly and say that the draft is un-voiced, meaning it is not matched to the owner's style, and it is not to invent a personality.